**Argo CD and similar tools while a database is restored**

Argo CD, or any comparable tool that manages your deployment of self-hosted Claude Managed Agents, needs its automated sync switched off before a database restore. Left on, sync can revert the changes you make and bring back components you deliberately stopped. Two conditions must both hold before you switch it on again: everything is running once more, and the source that the tool syncs from matches what you actually deployed.